For Claude Managed Agents on Claude Platform on AWS, archiving an agent with `POST /v1/agents/{id}/archive` requires `ArchiveAgent`, distinct from the `UpdateAgent` action that `POST /v1/agents/{id}` requires. New agents come from `POST /v1/agents` under `CreateAgent`, and `GET /v1/agents` is gated by `ListAgents`. An agent's versions at `GET /v1/agents/{id}/versions` use the same permission as `GET /v1/agents/{id}`, namely `GetAgent`. These IAM actions live in the `aws-external-anthropic` namespace and count as Data (data-plane) events in CloudTrail.